**Our team uses Claude through Google Cloud, the Anthropic managed setup. What URL and authentication should I use to list a vault's credentials there?**

On Google Cloud (Anthropic managed), the beta List Credentials call goes to `claude.googleapis.com`, with your project and workspace ID written into the URL path ahead of `/invoke/v1/vaults/$VAULT_ID/credentials`:

```bash
curl https://claude.googleapis.com/v1/projects/$ANTHROPIC_GOOGLE_CLOUD_PROJECT/locations/global/workspaces/$ANTHROPIC_GOOGLE_CLOUD_WORKSPACE_ID/invoke/v1/vaults/$VAULT_ID/credentials \
    -H 'anthropic-version: 2026-10-21' \
    -H 'anthropic-beta: managed-agents-2026-04-01' \
    -H "Authorization: Bearer $(gcloud auth application-default print-access-token)"
```

The bearer token is the access token that `gcloud auth application-default print-access-token` prints. The location segment in this URL is `global`, and the request carries the `anthropic-version: 2026-10-21` and `anthropic-beta: managed-agents-2026-04-01` headers.